**Fixing an `unshare` failure in Claude Code's Bash sandbox**

On Linux and WSL2, a shell command that Claude runs inside Claude Code's Bash sandbox can stop with this output:

```text
unshare: unshare failed: Operation not permitted
```

This is one of the errors seen with programs that create user namespaces. One setting addresses it, but using that setting can allow code to break out of the sandbox, so weigh the risk first. Its name is `sandbox.allowNestedUserNamespaces`.